**We're evaluating Claude Fable and Claude Mythos for a long-running assistant. Do they get threshold compaction, or just the more familiar families?**

Both are supported. Threshold compaction is the beta feature (header `compact-2026-01-12`) that summarizes older context automatically when input tokens reach a threshold. Apart from its supported 4-series models, it works with these:

- Fable: `claude-fable-5`, `claude-fable-5-1`, `claude-fable-5-2`
- Mythos: `claude-mythos-5`, `claude-mythos-5-1`, `claude-mythos-5-2`, `claude-mythos-preview`
- Opus: `claude-opus-5`, `claude-opus-5-5`, `claude-opus-5-6`
- Sonnet: `claude-sonnet-5`, `claude-sonnet-5-5`, `claude-sonnet-5-6`
- Haiku: `claude-haiku-5-5`

Any of the three Fable IDs or four Mythos IDs above can therefore go into your evaluation with compaction turned on. On the Messages API, opt in by adding `compact_20260112` to `context_management.edits`.